Editing an environment variable is only the first step of a fix when Claude Code has trouble with Claude Models on Google Cloud (Anthropic managed). Suppose a developer corrects `ANTHROPIC_GOOGLE_CLOUD_PROJECT` to hold the right Google Cloud project ID. The developer next restarts Claude Code, and afterwards confirms that the new value shows up by entering `/status` at the Claude Code prompt.